**Q: Quickest way to print a full Claude message as JSON in Python?**

`message.to_json()`. A message returned by the Anthropic Python SDK is a Pydantic model, and this built-in helper serializes that model to JSON:

```python
import anthropic

client = anthropic.Anthropic()
message = client.messages.create(
    model="claude-opus-5-6",
    max_tokens=1024,
    messages=[{"role": "user", "content": "Write a haiku about rain."}],
)
print(message.to_json())
```

No custom serializer is required; the method is available on the object that `client.messages.create()` gives back. Choose it when the output you want is JSON. If you would rather keep working with the data in Python as a plain dictionary, the matching helper is `message.to_dict()`.